**Allow package managers and Allowed domains in a shared environment**

**Allow package managers** and **Allowed domains** are the two fields that appear under **Limited** network access when an Owner edits a shared Claude Code cloud environment. With the unified HIPAA configuration applied, checking **Allow package managers** allows the npm, Yarn, PyPI, and crates.io registries and a few other hosts, such as Ubuntu's package archives and `raw.githubusercontent.com`. It doesn't grant the whole default allowlist. **Allowed domains** takes each other host by its exact name. An Owner can use either field or both.